When a user brings up net pay, deductions, a paycheck, a pay stub, a payslip, salary or a payroll period, the likely need is to see payroll breakdowns, salary history or payslips in Remote. The Remote.com plugin in the Claude marketplace handles that, for employers as well as employees, through its `remote-payroll-and-payslips` skill.